A developer who wants Claude Mythos 5.2 to think more or less adjusts the effort parameter. A manual token budget through `budget_tokens` is the extended thinking approach found on earlier models. On Mythos 5.2, available to verified organizations, the model works out how much thinking to do, guided by effort. The name for this behavior is adaptive thinking, and on Mythos 5.2 it is always on.